**Worked example: trimming the cost of a tuned Claude app**

A team runs a mid-tier, current-generation Claude model at high effort with a prompt they have already tuned. Their eval passes, and they want a lower bill.

They begin where they are and lower effort, testing medium and then low. They include medium deliberately. Effort curves differ by model family and may not rise steadily: one measured family did better at medium than at high, and another measured curve had a knee that testing only the endpoints would hide.

For each pair of neighboring settings they compare realized thinking tokens. Had the higher setting produced no change in thinking tokens, the effort dial would be dead for that family, and the higher settings would amount to the same cell at a greater price.

Suppose medium passes but still looks expensive. Nothing in a sweep like this prompts a move to a stronger model, because quality is fine. The team therefore runs one more probe as a fixed rule: the next tier up at low effort. Adjacent tiers have overlapping cost bands, so the higher tier might be cheaper. One measured program saw the top tier's low-effort cell come in near 0.8× and near 1.5× the cost of the mid tier's medium cell on two draws, solving more cases in each, against a mid cell drawn only once.

When writing up results, the team expresses each cell's cost as a ratio to the others on one billing basis, which holds up better than absolute amounts.